`event_deltas[]` accepts exactly two values on a Claude Managed Agents event stream: `agent.message` and `agent.thinking`. The query parameter opts one stream connection into live previews, which are events emitted while the model is still generating. It is repeated once for each event type to preview:

```
GET /v1/sessions/{id}/events/stream?event_deltas[]=agent.message&event_deltas[]=agent.thinking
```

The server answers with a 400 when any other value is supplied, and also when a request carries more than 100 values.